**`errorCode: "credits_required"` on `SDKRateLimitEvent` (TypeScript Agent SDK)**

`errorCode` is an optional field inside `rate_limit_info` on `SDKRateLimitEvent`, the message the Claude Agent SDK for TypeScript emits when a session encounters a rate limit. The value `"credits_required"` means the rejection comes from a claude.ai subscription that has exhausted its included usage. The session cannot continue until the user buys usage credits. This field requires Claude Code v2.1.181 or later.

```typescript
if (
  message.type === "rate_limit_event" &&
  message.rate_limit_info.errorCode === "credits_required"
) {
  console.log("Included usage is exhausted. Buy usage credits to continue.");
}
```